**`principal_emails` and `principal_groups`**

`principal_emails` and `principal_groups` are the two Claude apps gateway tables marked as containing personally identifiable information (PII). The first holds each principal's last-seen email, display name, and identity provider (IdP) groups. The second, present from gateway v2.1.317, holds the IdP groups in each principal's tokens, by UTC day. `admin.identity_retention_days`, default 90, governs both. The clock starts at last activity for `principal_emails` and at the row's day for `principal_groups`.